# Respond 200 first when handling Zoom RTMS webhooks

Sending a 200 response before doing any other work is flagged as critical in the webhook handler of the Zoom plugin's SDK-free RTMS example, found in anthropics/knowledge-work-plugins. Only afterward does the handler check the event name. Streams begin with `meeting.rtms_started`, `webinar.rtms_started` or, for Video SDK, `session.rtms_started`, and they finish with `meeting.rtms_stopped`, `webinar.rtms_stopped` or `session.rtms_stopped`. The route's opening lines are:

```javascript
app.post('/webhook', (req, res) => {
  // CRITICAL: Respond 200 IMMEDIATELY before any processing!
  res.status(200).send();
```